`confirm_routing` is a preference in Anthropic's commercial-legal plugin, and it is on by default. It determines what happens when the reviewer starts on a contract: either the reviewer confirms the routing decision with the user first, or it proceeds silently. The routing decision covers which skill or skills will run and which exhibits attach to which skill. During setup, the plugin's cold-start interview asks the user which of the two behaviors they prefer.